On claude.ai and in the Claude apps, Claude Opus 4.8 operates with a system prompt that Anthropic has published. A developer curious about its wording can read the text at https://platform.claude.com/docs/en/release-notes/system-prompts/overview#claude-opus-4-8. That address opens the system prompts release notes of Claude Platform, and the trailing `#claude-opus-4-8` is the anchor for this model's entry.